Seeing a single `Verified` line from the Claude Enterprise MCP tunnel release check means that the second artifact failed and the script quit there. Any count below three blocks deployment. An artifact `$REF` (the chart or one of the two images, by digest) earns its line by passing two checks that share these options:

```bash
set -- \
  --certificate-identity-regexp '^https://github\.com/anthropics/(mcp-gateway|tunnel)/\.github/workflows/publish\.yml@refs/heads/main$' \
  --certificate-oidc-issuer https://token.actions.githubusercontent.com
cosign verify "$@" "$REF" > /dev/null &&
  cosign verify-attestation --type slsaprovenance1 "$@" "$REF" > /dev/null &&
  echo "Verified $REF"
```

With cosign 3 or later, provenance is the job of `cosign verify-attestation --type slsaprovenance1`, and the signature is the job of `cosign verify`.